Old tool results can be cleared from a Claude API conversation through context editing, which is in beta. A Go program lists `anthropic.AnthropicBetaContextManagement2025_06_27` in `Betas`, sends the request with `client.Beta.Messages.New`, and adds an edit whose `Trigger`, `Keep` and `ClearAtLeast` fields configure the clearing:

```go
edit := &anthropic.BetaClearToolUses20250919EditParam{
    Trigger:      anthropic.BetaClearToolUses20250919EditTriggerUnionParam{OfInputTokens: &anthropic.BetaInputTokensTriggerParam{Value: 30000}},
    Keep:         anthropic.BetaToolUsesKeepParam{Value: 3},
    ClearAtLeast: anthropic.BetaInputTokensClearAtLeastParam{Value: 5000},
}
```

The pointer then goes into `ContextManagement.Edits` as `{OfClearToolUses20250919: edit}`. The Anthropic Go SDK calls this edit `BetaClearToolUses20250919EditParam`.